Counting stored files is an easy place to get a low number by accident. When a Python program counts its Claude Files API files, it should walk through the list result directly, so that the Anthropic SDK fetches each page automatically:

```python
count = 0
for f in client.files.list():
    count += 1
print(count)
```

The pitfall is an attribute on that same result. Swapping the loop target for `client.files.list().data` restricts the count to the first page and skips whatever sits on later pages. Reach for `.data` only if a single page is really what you want.